**Once the MCP client has its access token, what standard covers using it on requests?**

That is RFC 6750, Bearer Token Usage, which authorization in the Model Context Protocol (MCP) builds on for servers that use HTTP-based transports. You can send a token by hand to a protected test server at `http://localhost:3000/mcp` like this:

```bash
curl -i -X POST http://localhost:3000/mcp -H "Content-Type: application/json" -H "Authorization: Bearer <token>"
```

The command shows whether the server refuses the token with a `401` or a `403`. Treat these values as credentials on the server side, and remove `Authorization` headers and tokens from your logs.